**My Claude agent hands work to subagents. I've spent three tuning rounds changing `effort` and the eval hasn't moved at all. What should I have checked?**

Check whether the setting ever reached the subagents. In a hillclimb, where you change the app and re-run a fixed eval each round, a flow that spawns subagents needs two confirmations up front. First, the parameters you are iterating on (model, effort, prompt) must actually arrive at every subagent. Second, your traces must capture the subagents' turns. A knob that silently fails to propagate turns every round spent on it into a no-op, so your three flat rounds may say nothing about `effort` itself. Verify the propagation before you spend another round.